**First eval I've ever built for a Claude app. What's the bare minimum to check before I pay for a complete pass?**

Four checks, which take minutes and catch most wiring bugs in the runner and grader:

- **Oracle and null:** send known-correct output and empty or constant output through the pipeline, expecting about 100% and about 0%.
- **Judge test:** if a model does the grading, give it bad answers and confirm it fails them.
- **Induced API error:** break a call on purpose and confirm it's logged as `status: error`, not `grade: 0`.
- **Noise floor versus target:** compare the noise seen in your small pilot run with the change you hope to see.

A bug found at this stage costs minutes rather than a full paid run.